**Publishing a Claude Code plugin**

Publishing a Claude Code plugin covers three activities: versioning the plugin, putting it in a marketplace, and submitting it for review. The plugin itself is a directory of components such as skills, agents, hooks, and MCP servers, named by its `plugin.json` manifest. That manifest can carry a `version` field, as in this example:

```json
{
  "name": "my-plugin",
  "description": "Migrated from standalone configuration",
  "version": "1.0.0"
}
```

Publishing is not needed for local testing, since `--plugin-dir` loads a plugin for one session without installing it.